Before a board meeting, a finance analyst wants some assurance that the slides Claude generated will open without PowerPoint refusing or repairing them.

Anthropic's `pptx` skill, in the anthropics/skills repository, tells Claude to run a checker after the `pptxgenjs` call `writeFile()` saves the deck:

```
python scripts/office/validate.py deck.pptx [--original src.pptx]
```

It runs schema, relationship, content-type, chart and slide checks, and each failure names its fix. It catches many of the faults PowerPoint refuses or repairs. For any deck derived from a template, such as one on the analyst's company template, `--original` should be passed: it baselines the schema checks against the template, so the template's own XSD (XML schema) errors aren't counted as the new deck's. The skill says to fix faults in the generator script, not by hand-editing the packed XML.